With a submission date approaching, a product manager asks her engineer what the server must send with each response so that the app can pass Zoom's store review. According to the quick start in the Zoom plugin, a partner-built Claude plugin in anthropics/knowledge-work-plugins, OWASP security headers are required for Zoom Marketplace approval. The Hello World Zoom App sets four of them in an Express middleware placed before its routes:

```javascript
app.use((req, res, next) => {
  res.setHeader('Strict-Transport-Security', 'max-age=31536000');
  res.setHeader('X-Content-Type-Options', 'nosniff');
  res.setHeader('Content-Security-Policy', "frame-ancestors 'self' zoom.us *.zoom.us");
  res.setHeader('Referrer-Policy', 'same-origin');
  next();
});
```

The engineer can add this block to `server.js`. The `Content-Security-Policy` value names the app's own origin, `zoom.us` and `*.zoom.us` as frame ancestors, and `Strict-Transport-Security` carries a max-age of 31536000.